An out-of-date branch can merge changes that GitHub's list of changed files leaves out, for instance edits to a file moved by a previously merged commit. That matters to the `pr-review-crew` quickstart in anthropics/claude-quickstarts, whose count of required approvers comes from that very list. For this reason the default branch's protection or ruleset turns on "Require branches to be up to date before merging", alongside requiring `review-crew / people` with GitHub Actions as the source. Both settings are prerequisites of the pull request review crew's enforce mode.